A new integration with Claude's web search tool normally needs no organization-level setup, because web search starts out enabled. If a Messages API request that includes the tool is nevertheless refused with HTTP 400, the error type is `invalid_request_error`, and the message says web search is not enabled, an administrator has switched the feature off. No search result with an error code comes back in that case. The switch, along with the organization's domain restrictions for search, is in the Claude Console at platform.claude.com/settings/capabilities.